**Q: How would I tell whether Claude Security's gates break normal use of the application?**

Through a regression test suite that Claude writes. Stage 1 (Default Attack Surface Reduction) of the Claude Security plugin's attack-surface-analysis skill has the suite cover all basic functionality of a default install: front end, login, content creation and editing, feeds, search, API writes, or whatever the target's defaults offer. It is meant to pass on the ungated default install first, which sets the baseline, and then to pass unchanged with every gate applied. (A gate is a patch that closes off unused default-reachable code.) If Claude's reading shows that a gate would break any check, that gate is not a zero-behavior-change gate, and Claude reworks or drops it.